**Q: New to streaming clients. What is allowed to block inside the loop that reads my Claude Managed Agents events, given that the session has async tools?**

Keep slow work out of it. With async tools, the agent goes on working while calls run, so the loop that reads the stream has to keep reading. Move two things elsewhere. Slow tools run in the background, for example on a Python thread:

```python
import threading

# run(call) is your function: it executes the tool and sends the result
threading.Thread(target=run, args=(call,)).start()
```

In a chat client, reading the user's input also happens outside that loop, and each message goes out at once with `events.send`. Calls can run at the same time in such a session, so guard anything that your tools share.